# Briefing: Instructions for Claude in GEO/SRA Data Acquisition

**Context.** GEO/SRA Data Acquisition is a reference in the nextflow-development skill, which belongs to the bio-research plugin in Anthropic's knowledge-work-plugins GitHub repository. It covers downloading raw sequencing data from NCBI GEO/SRA and getting it ready for nf-core pipelines, and it gives Claude four instructions for assisting users with that work.

**The four instructions.**

- Always fetch study info first, so that the user sees what data is available.
- Ask for confirmation before downloading. Claude is told to present the sample groups and their sizes, then use AskUserQuestion to ask which subset to download.
- Suggest an appropriate genome and pipeline, based on the organism and the data type.
- Return to the main SKILL.md workflow after data preparation is complete.

**Where the user decides.** The workflow marks two decision points. The first comes after the study summary has been presented, when the user confirms the genome and pipeline. The second comes after the samples have been grouped by condition, for example treated versus control, when the user selects the sample subset to download. Both fall before the FASTQ download starts.

**A sample confirmation question.** The reference offers this example of how to ask:

```
Question: "Which sample group would you like to download?"
Options:
  - "RNA-Seq:PAIRED (42 samples, ~87 GB)"
  - "RNA-Seq:SINGLE (7 samples, ~4.5 GB)"
  - "All samples (49 samples, ~92 GB)"
```

Each option states its sample count and approximate size, which matches the instruction to present groups and sizes before asking.